A Claude agent has two inputs: a goal and a set of tools. The developer building on the Claude API does not define a rigid sequence of steps for it. Claude instead figures out how to combine the available tools to achieve the objective. This distinguishes the agent from a workflow, in which the developer fixes the order of operations ahead of time.